On-demand compaction is one form of compaction, the Claude API's server-side edit that summarizes a conversation and continues from the summary. The other form is token-threshold compaction. Where a platform offers the on-demand form, Anthropic's documentation prefers it to the token-threshold one. Because the preference depends on availability, check Anthropic's Compaction page for the current status and the supported platforms before designing around it.